**Q: I've run a fair number of trials and would guess the clinical-trial-protocol skill locks alpha and power so users can't change them. True?**

No, they are adjustable. The sample size calculation in the skill, part of Anthropic's anthropics/healthcare repository, treats three parameters as optional, each with a default. Alpha, the Type I error rate, defaults to 0.05. Power defaults to 0.80, and the expected dropout rate to 0.15. Claude is instructed to ask whether you want to customize them, with No as the default answer. Say Yes, and it is to ask you for each of the three values in turn.